New hires on the help desk of a grant-application writing tool must coach nonprofits by phone through agreeing to pay for their own Claude usage, without seeing the caller's browser. They need the sequence memorized.

The callers are on the approval page of Linked billing, a beta feature of Claude Platform OAuth. Each screen shows the app's name and a **Cancel** button:

1. **Select an organization**: pick the Claude organization to link. People in only one Claude Platform organization skip this.
2. **How it works**: read that the organization pays for this usage at its own rates, then click **Continue**.
3. **Set a monthly spend limit**: enter the app's spend cap, or continue without one.
4. A last screen: review what the app can do, including the cap, and click **Link and authorize**.

Behavior can change during the beta.